Get Token Usage Over Time, Get Per-User Token Usage, Get Cost Over Time and Get Per-User Cost are the four analytics endpoints that the Claude API beta reference marks [Legacy]. Each spans a date range. The first two report tokens, over time and per user; the last two report cost in USD, over time and per user.

```
GET /v1/organizations/analytics/usage_report
GET /v1/organizations/analytics/user_usage_report
GET /v1/organizations/analytics/cost_report
GET /v1/organizations/analytics/user_cost_report
```